Grace set a default permission mode in her Claude Code settings.json, but the background jobs she started from the agent view ran in auto mode anyway. She also wanted those jobs to keep the model and effort level she had set after sitting idle.

Both points were addressed in Claude Code 2.1.143. Background sessions launched from `claude agents` now honor `permissions.defaultMode` from settings.json; previously that value was overridden to auto mode. Background sessions also preserve the model and effort level that the user set after waking from idle. Once Grace runs 2.1.143 or later, the mode in her settings file applies to sessions she dispatches from `claude agents`, and an idle session wakes with the model and effort she chose.